Half of the laptops at Declan's engineering firm run the current Claude Desktop and half lag several releases behind. He plans to switch the company's plugin catalog to per-plugin settings today so that he can retire an outdated plugin.

He should update every device first. Per-plugin levels in Claude Desktop on 3P come from setting a plugin marketplace entry's `installationPreference` to `"by_plugin"`, which requires Claude Desktop 20.3155.0 or later. An earlier version ignores the whole entry, with two consequences:

- It adds no plugins from the marketplace.
- A device that already has the marketplace keeps its plugins, including the ones set to `"not_available"`, the level that otherwise hides a plugin and stops loading it.

On the older laptops, Declan's outdated plugin would stay in place and no new plugins would arrive. He brings all devices to 20.3155.0 or later, then sets `"by_plugin"`.